**No jurisdiction list on hand. What will the employment-legal interview ask instead?**

When you share no jurisdiction document, the cold-start interview of the employment-legal plugin, in Anthropic's claude-for-legal repository, collects the footprint through four questions. It asks for every US state with at least one employee, and it means all of them. It asks for every country outside the US, and whether the company is remote-first or office-based. Last, it asks which state has the most employees. That final answer has a lasting role: the state with the largest headcount becomes your default jurisdiction whenever a question doesn't specify one.